**Keeping files that Claude generates in a Slack thread**

Suppose Claude writes a script during a Claude Tag session and the file never leaves the working environment. After the thread goes quiet and someone replies, that script is gone. Asking Claude to post the file in the thread or push it to a branch avoids the loss, because Slack posts, branches and pull requests survive, as do the thread and its visible work. The cause is the release and rebuild of the thread's sandbox, the ephemeral environment where the session runs.